A strong prompt for a Claude customer support agent does two jobs at once. It gives Claude enough direction and context to respond appropriately, and it leaves Claude enough flexibility to handle a wide range of customer inquiries. In Anthropic's car insurance chatbot example, direction and context come from a role definition for the assistant plus static information about the company, such as its products and business hours.